**How to Declare a Python Environment with the Anthropic Terraform Provider**

These steps install the Anthropic Terraform provider and declare a cloud environment with Python packages. The provider handles an Anthropic organization and Claude Managed Agents resources as code. Because it is pre-release software in public beta, Anthropic cautions that breaking changes may require you to update your configuration.

1. Reference the provider with `source = "anthropics/anthropic"`. No other source address is official. A provider runs with access to your Anthropic credentials, so one installed from a different address could read them.

2. Run `terraform init`, which installs the provider from the Terraform Registry.

3. Declare an `anthropic_beta_environment` resource. The documented example follows, and its name, host and packages are sample values to replace with your own.

```terraform
resource "anthropic_beta_environment" "example_beta_environment" {
  name = "python-data-analysis"
  config = {
    cloud = {
      networking = {
        limited = {
          allow_package_managers = true
          allowed_hosts          = ["api.example.com"]
        }
      }
      packages = { pip = ["pandas", "numpy"] }
    }
  }
  description = "Python environment with data-analysis packages."
}
```

4. Check the `allow_package_managers` line. This setting, inside the `limited` network policy, permits outbound access to public package registries such as PyPI and npm, beyond the domains in `allowed_hosts`. Its default on creation is `false`, and it must be `true` when `packages` are specified, as they are here.

5. Remember that deleting the `allow_package_managers` line later does not switch the setting off. Removing it from the configuration keeps the current value.